**Q: Our developers finished an MCP server that uses OAuth sign-in. How do we get it in front of employees in the Claude app, and what does each of them have to do?**

There is one step for the company and one for each person. The company enters the MCP server's URL in the Claude app's organization settings, under **Connectors**. Each member then finds the server in their own list of connectors and clicks **Connect**, which opens the company's usual sign-in page. After the member signs in, Claude can act in that person's name. With a meeting room server, for example, a staff member who has connected can ask Claude for a room, and Claude books it under their name.